**Q: Is context editing something every Claude agent needs on day one?**

Not usually. Context editing removes old `tool_result` blocks (tool output returned to Claude) from a conversation's history, so its value depends on having stale results to remove. For a high-volume agent on the Claude API, add it once individual conversations run long enough that their early tool results have become irrelevant.

The signal is the length of each conversation, not total traffic. Many short conversations leave little stale output to trim, whereas a long research session may carry early lookups that no longer bear on the task. The day-one step for a high-volume agent is prompt caching on tool definitions, and context editing comes in as conversations grow.